Once three tool calls from one Claude response have run, the Messages API conversation grows by two messages. The first is the assistant message holding Claude's response content, and the second is one user message holding all three outputs. A Python loop does this as follows, with `resp` as the response:

```python
messages.append({"role": "assistant", "content": resp.content})
messages.append({"role": "user", "content": results})
```

The `results` list contains exactly one `tool_result` block for each `tool_use` block, the tool requests that Claude made.